A verified but unlinked Azure subscription is an outcome you can reach in Claude Platform's Verification Portal, and it calls for no change in Azure: access was verified, so keep the setup exactly as it stands. The next step depends on who uses Claude. When your own customers use it through your product, skip any further linking attempt and contact your account team. In other cases, follow the specific message that the portal displays.